The partner-built Zoom plugin in Anthropic's knowledge-work-plugins repository closes its design guidance for Zoom Video SDK macOS apps with this rule: "Treat join, share, and leave as explicit transitions." It names exactly three actions, which are join, share, and leave. The rule follows two others on the macOS Architecture Concept page, one on centralizing SDK access in a coordinator/service boundary and one on separating render state from transport/session state.